Holding the `user` or `developer` role on a self-hosted Claude Managed Agents server doesn't give a person access to files that colleagues upload through the Files API, a preview feature on these servers. One exception exists. If a colleague's upload is among the files of a session that the person can read, it falls within reach. Otherwise the role covers only the person's own uploads, unlike administrators and the server API key, which reach every file.